**Q: I'm new to Claude Code and just joined a team that commits its CLAUDE.md. I have a few preferences of my own that my teammates don't need. Where do those go?**

Put them in `.claude.local.md`, and add that file to `.gitignore`. This recommendation comes from the claude-md-improver skill, in the CLAUDE.md Management plugin of Anthropic's claude-plugins-official repository, which names `.claude.local.md` as the place for personal preferences not shared with the team. The skill describes the project root `./CLAUDE.md` as the primary project context, checked into git and shared with the team. It describes `./.claude.local.md` as local overrides: personal settings that are gitignored and not shared.